**Q: We're an Enterprise organization with HIPAA enabled, and nobody can reach Claude Code in Claude Desktop. I assumed HIPAA blocks it permanently. Is that right?**

It isn't permanent. In Enterprise organizations that have HIPAA enabled, the **Desktop** toggle in the Claude Code admin settings console is off by default, and applying the HIPAA configuration can turn it off. That toggle controls access to Claude Code in the desktop app, and an Owner can turn it on, so ask an Owner to do that.

**Cloud sessions** and **Remote Control** are also off by default in these organizations, and they carry an extra condition. With the HIPAA configuration applied, an Owner can turn those two on once the organization has the unified HIPAA configuration.